The Coupler.io plugin for Claude works by connecting to the data flows that a user has in Coupler.io. With that connection in place, business data can be analyzed within Claude, covering multi-channel marketing, financial, sales, e-commerce and other kinds of business data. It also allows marketing, sales and finance metrics to be queried from hundreds of sources.